An inside sales rep works through a package where the finish is never mentioned and the material reads one way in the email and another on the drawing. She wants to know whether both problems belong on one list.

The intake form in the claude-for-manufacturing plugin keeps them apart, because a value never stated needs a question to the customer and a contradictory one needs a decision.

The finish goes in `missing_register`, for fields never stated. Each entry requires `line_no` (integer or null), `field`, `why_it_matters` and `should_have_come_from`.

The material goes in `ambiguous_register`, for fields stated more than once, differently. Each entry requires `line_no` (integer or null), `field`, `values_found` and `why_it_matters`. In `values_found`, every value carries its own `source_ref`, so the rep can see which document said what.